**Worked example: mouse RNA-seq from genome check to gene counts**

A bench scientist has RNA-seq data from mouse samples and is using the nextflow-development skill from Anthropic's bio-research plugin (knowledge-work-plugins repository), which runs nf-core pipelines with Nextflow. The environment check and the test profile have passed, and `samplesheet.csv`, the file that lists the FASTQ inputs, is ready.

The mouse reference is GRCm39. The skill's genome script reports whether it is available, and the second command fetches it if it is not installed:

```bash
python scripts/manage_genomes.py check GRCm39
python scripts/manage_genomes.py download GRCm39
```

Next the scientist confirms the aligner. Memory is not a constraint here, so the choice is star_salmon, which the skill recommends for rnaseq. On a low-memory machine the skill's alternative would be hisat2.

Filling the skill's command template with the pipeline name, version 3.22.2 and the genome gives:

```bash
nextflow run nf-core/rnaseq \
    -r 3.22.2 \
    -profile docker \
    --input samplesheet.csv \
    --outdir results \
    --genome GRCm39 \
    -resume
```

When the run ends, Step 6 (Verify Outputs) supplies two checks. The first looks for the MultiQC report, and the second searches the Nextflow log for the success message:

```bash
ls results/multiqc/multiqc_report.html
grep "Pipeline completed successfully" .nextflow.log
```

The scientist then opens the two files that the skill names as key rnaseq outputs. Gene counts are in `results/star_salmon/salmon.merged.gene_counts.tsv`, and TPM values are in `results/star_salmon/salmon.merged.gene_tpm.tsv`.